**Why would a key name from a customer need sanitizing? It's only an identifier I hand to the `ant` CLI.**

The `ant` CLI doesn't always take a value literally. Given something like `@.env`, it treats the value as a file name and sends the contents of that file. A customer-supplied string could therefore send one of your local files.

When you register a customer's key for Enterprise Frontier Safeguards (EFS) through the Admin API on Claude Platform, accept a value only if it consists of letters, digits, `:`, `/`, `.`, `-` and `_`. A Python check can enforce that:

```python
import re

def is_allowed(value: str) -> bool:
    return re.fullmatch(r"[A-Za-z0-9:/._-]+", value) is not None

print(is_allowed("@.env"))  # False
```

Apply it to every key value that the customer sends back.